The outreach exercise in Anthropic's Founder's Playbook begins with the founder giving Claude Cowork a validated interview target profile, the description of who should be interviewed. The founder asks for three deliverables: a prospect list, a personalized outreach sequence, and a tracking sheet with columns for outreach status, follow-up cadence and interview completion. Once these are in place, Claude Cowork runs the coordination while the founder focuses on preparing for the conversations themselves.